**Worked example: an Owner answers questions about chat ratings on a Claude Team plan**

Priya is an Owner of her company's Claude Team plan. A colleague, Marcus, sends her three questions about the thumbs up and thumbs down ratings in Claude.

His first question is who receives a rating. Priya tells him that thumbs up / thumbs down feedback from members of a Team or Enterprise organization is submitted to Anthropic.

Marcus then asks whether the company has any control over this. It does, Priya explains. A Primary Owner or Owner of a Team or Enterprise plan manages members' ability to submit that feedback, and she holds the Owner role herself. If the company wanted a change, she would use the toggle for the "Rate chats" setting, which is the organization's control for thumbs up / thumbs down feedback.

Last, he wants to know how Anthropic handles feedback once it has been sent. Priya points him to Anthropic's Privacy Center, where the article "How long do you store my organization's data?" gives more information on the collection, use, and storage of feedback data.

Had the company been on a Claude Enterprise plan, her three answers would have been the same: the feedback goes to Anthropic, a Primary Owner or Owner toggles "Rate chats" to manage whether members can submit it, and the Privacy Center article describes how feedback data is treated.